Deployment day is close for a museum's exhibit-cataloguing agent, and the developer is filling in the server's environment variables. Her Python service wakes on a webhook and runs tools for a Claude Managed Agents self-hosted sandbox, meaning tool execution happens on the museum's server. She needs to know which credentials go where.

Three variables matter. `ANTHROPIC_ENVIRONMENT_KEY` holds the environment key generated in the Console, and it is passed to the async client as `auth_token`. `ANTHROPIC_ENVIRONMENT_ID` identifies the self-hosted environment. `ANTHROPIC_WEBHOOK_SIGNING_KEY` never appears in her code, because the client reads it from the environment for `client.beta.webhooks.unwrap()`, the call that verifies deliveries.

```python
import os
import anthropic

environment_key = os.environ["ANTHROPIC_ENVIRONMENT_KEY"]
environment_id = os.environ["ANTHROPIC_ENVIRONMENT_ID"]
client = anthropic.AsyncAnthropic(
    auth_token=environment_key,
)
```